A validation rule in a sheet-music analysis tool rejects any log row where the "tokens lost from cache" number exceeds the request's input count. A few rows fail, and the developer suspects corrupted data.

The data can be fine. In cache diagnostics on the Claude API, the four `*_changed` reasons (`model_changed`, `system_changed`, `tools_changed`, `messages_changed`) carry an integer called `cache_missed_input_tokens`. It estimates how many input tokens fell after the point where the request diverged from the previous one, which shows roughly how much cacheable prefix was lost. The estimate comes from byte lengths before tokenization, so it can differ from `usage.input_tokens` and occasionally exceed it.

The rule should be removed. The number works as a magnitude indicator, for instance to decide which divergence is worth fixing first, and it should not be treated as a billing figure.